**What happens when an MCP request keeps failing after re-authorization**

Suppose an MCP client received an `insufficient_scope` error, re-authorized with a larger scope set, and sent the same request again. It has only a few attempts with the new authorization. When those attempts are used up and the request has not succeeded, the last step of the step-up flow in the Model Context Protocol authorization specification (version 2026-07-28) has the client handle the case as a permanent authorization failure.